**What exactly is Entra Workload Identity, and who signs the token file that shows up in my container?**

Entra Workload Identity is the Workload Identity Federation path to the Claude API for workloads running in an Azure Kubernetes Service (AKS) pod. It federates two identities: a Kubernetes service account and a user-assigned managed identity.

The file comes from Kubernetes, which projects a service account token into the pod at the path stored in the `AZURE_FEDERATED_TOKEN_FILE` environment variable. The AKS cluster's OpenID Connect (OIDC) issuer signs it. Despite the "Azure" in the variable name, Microsoft Entra ID did not issue that token. On the Entra-mediated path, the pod first redeems it for an Entra-issued access token, and that second token is what goes to Anthropic.